"Here's the deal folder. Draft an investment memo." With a prompt like this, a Claude Cowork user asks for new work to be made: Claude reads the files, connects to the tools, and creates an output such as a deck, email, spreadsheet or diagram. Anthropic's guide "Deploying Claude across your organization" uses that prompt to illustrate Level 1 of its maturity model, the rung just above chat Q&A at Level 0.